# How Claude Code captures command output, and how that capture can fail

Claude Code writes the output of every Bash and PowerShell command to a file inside its temporary directory. Two kinds of tool error come from that file: the path can't be trusted, or there is no room to store it. These errors apply in the CLI, the Desktop app, and cloud sessions.

**An untrusted path.** Each time Claude Code opens a Bash output file, it verifies that the path still reaches the file it made, with no symbolic link, extra hard link, or moved directory in the way. A failed check produces `task output swap refused (...)` in the Bash tool result, and Claude Code neither reads nor writes through that path. The words in parentheses identify the check: `tasks dir moved or linked`, `output symlink was re-pointed`, `output file identity changed`, and `not a regular file` all describe something at or along the path that is no longer the original file. A `To recover:` sentence follows only some of them. When the failure happens while the command is running, Claude Code stops it and reports `Command killed: its output file was replaced or could no longer be verified`.

**No room.** If the volume, or your quota on it, is too full for the file to be created, the command never starts and nothing runs:

```text
The command was not started: this computer's disk is full (ENOSPC) on the volume holding /tmp/claude-501 (Claude Code's temporary directory)
```

Lines that begin `Disk full:`, `Disk quota used up:`, or `Nearly out of inodes:` describe a different situation, in which the command did run and exited with a nonzero code. They name the temporary directory too. A `Disk full:` line can mean the printed output was lost and that the command's own writes may have failed with "No space left on device".